**Tracking MCP servers and directory listings in the compliance feed**

An organization that drafts its own MCP directory listing sees `mcp_directory_server_created` in the Claude Compliance API's `GET /v1/compliance/activities` results. Edits follow as `mcp_directory_server_updated`, publication of the approved listing as `mcp_directory_server_published`, and deletion as `mcp_directory_server_deleted`. Servers in the organization use a separate set of names: adding one is `mcp_server_created`, changing its configuration is `mcp_server_updated`, and removing it is `mcp_server_deleted`. Setting or clearing the permission restriction on an individual MCP tool is `mcp_tool_policy_updated`.